**Q: My Go app shows Claude's text as it arrives. I assumed that meant giving up the automatic tool loop. True?**

You can have both. The Anthropic Go SDK offers `BetaToolRunnerStreaming`, created with `client.Beta.Messages.NewToolRunnerStreaming` from your `[]anthropic.BetaTool` slice and `anthropic.BetaToolRunnerParams`. Consume it with nested loops: the outer one ranges over `AllStreaming(ctx)`, and the inner one ranges over each events iterator.

```go
runner := client.Beta.Messages.NewToolRunnerStreaming(tools, anthropic.BetaToolRunnerParams{
	BetaMessageNewParams: anthropic.BetaMessageNewParams{
		Model:     anthropic.ModelClaudeSonnet5_6,
		MaxTokens: 1024,
		Messages: []anthropic.BetaMessageParam{
			anthropic.NewBetaUserMessage(anthropic.NewBetaTextBlock("What's the weather in Tokyo?")),
		},
	},
})

for eventsIterator := range runner.AllStreaming(ctx) {
	for event, err := range eventsIterator {
		if err != nil {
			log.Fatal(err)
		}
		switch e := event.AsAny().(type) {
		case anthropic.BetaRawContentBlockDeltaEvent:
			switch delta := e.Delta.AsAny().(type) {
			case anthropic.BetaTextDelta:
				fmt.Print(delta.Text)
			}
		}
	}
}
```

Reaching the text takes two type switches, first to `anthropic.BetaRawContentBlockDeltaEvent` and then to `anthropic.BetaTextDelta`.